Running an agent from an application after building and testing it in the Claude Console takes two steps in Claude Managed Agents, a beta feature. First, two identifiers are copied out of Console. Second, the application's code refers to them when it creates sessions. Those two identifiers are the agent ID, such as `agent_01J8XkN5uT3vHpLqRfWdY2`, and the environment ID, such as `env_01K2mPsT7hNwR4jXuLvCqD8`.